**One approval, two different things: EFS and the exemption compared**

An application in Anthropic's Verification Portal can lead to Enterprise Frontier Safeguards (EFS, in beta) or to a data retention exemption. The two are easy to confuse, and they ask different things of the applicant.

EFS comes with terms and program requirements. Meeting the requirements can take time, so a company that intends to accept the terms should start preparing while its application is under review.

The exemption concerns Covered Models, the models that require data retention. It lets an organization that already has Legacy zero data retention (Legacy ZDR) use supported Covered Models under Legacy ZDR, and it never switches Legacy ZDR on. Only internal-use organizations with HIPAA readiness off qualify, and an exemption obtained through this application leaves out Cyber Verification Program requests. Products for people outside the company are excluded too, promptable or not, because they count as **Customer use**. Once a product's organization receives that setting during Finish setup, the company can't reverse it by itself.

The decision page shows which outcome is open:

| Page shows | EFS | Exemption |
| --- | --- | --- |
| **Approved**, with **Finish setup** | Continue to Finish setup | Continue to Finish setup |
| **You're approved**, with **Set up organizations** | Terms not open to the company; click **Contact support** | Still available in Finish setup where Legacy ZDR applies |

Before a decision arrives, an organization with no existing exemption can use Covered Models only with data retention. A Legacy ZDR organization can turn on 30-day retention for a workspace, in which Anthropic retains prompts and responses. Approval doesn't switch that retention off; it continues until someone changes it on the Console's Data retention page.